Before giving a sprint to a moderation prototype, an engineering manager named Tomás wants to know whether the approach he read about was ever measured.

It was. The Claude Cookbook guide "Content policy enforcement with Claude" evaluates its pipeline, in which Claude extracts fields and a model-free rule engine decides, against labeled samples in three domains. The committed full run got 22 of 22 decisions correct (100%): 10/10 for `ad_creatives`, 6/6 for `product_listings` and 6/6 for `ugc` (community comments and reviews). By default the Python notebook runs only 2 samples per domain. Setting `RUN_FULL_EVAL=1` in the environment runs all 22.

Tomás should read the score with its condition attached. Every sample, brand and policy is synthetic, made up for the guide, and the rules illustrate the pattern without being compliance guidance.